**Self-hosted Managed Agents puts transcripts in your hands**

Self-hosted Claude Managed Agents is the arrangement in which you store each session's transcript, meaning its history. It differs from self-hosted sandboxes, where you host only the sandboxes and Anthropic runs everything else. In that second arrangement, Anthropic stores transcripts until you delete them, and legacy zero data retention (Legacy ZDR) doesn't cover them. Storing transcripts yourself doesn't keep the conversation entirely local, since model calls still carry it to your inference provider.